Copy-pasted replies that missed what a customer actually needed, rigid workflows, and early signs of agent burnout were problems Lyft faced in customer support before it adopted Claude. Buried in volume, Lyft's agents were racing to answer and close chats, so they could not take the time to understand each problem or put a face and name to the interaction. Anthropic's case study on Lyft says the overall experience felt robotic.